**`HookMatcher` (Claude Agent SDK for Python)**

`HookMatcher` wraps hook functions so that they can be registered with an agent. A hook is an async function that the Claude Agent SDK for Python calls on a lifecycle event. The class is imported from `claude_agent_sdk` and is constructed as `HookMatcher(matcher=None, hooks=[my_hook])`. The resulting object goes into a list under its event name in the `hooks` field of `ClaudeAgentOptions`.

```python
from claude_agent_sdk import ClaudeAgentOptions, HookMatcher

matcher = HookMatcher(matcher=None, hooks=[my_hook])

options = ClaudeAgentOptions(
    hooks={"UserPromptSubmit": [matcher]},
)
```